**The Anthropic rule and what it holds behind a forward proxy**

The Anthropic rule of the Helm chart's egress policy for a Claude Enterprise MCP tunnel is set through `networkPolicy.egress.anthropic` in `values.yaml`. To point it at an HTTP forward proxy, give it two things: the forward proxy's IP ranges and its port. Timing matters on a running stack. This edit is part of finishing the egress policy, which removes the pods' direct route to Anthropic, so make it only after each pod has been shown to use the forward proxy.